Helen is writing setup instructions for a friend who is borrowing her homemade Claude companion gadget. She needs to explain when a code will appear on its screen, and whether her friend must enter one every morning.

Her device requires LE Secure Connections bonding, as the Hardware Buddy BLE protocol reference (REFERENCE.md in anthropics/claude-desktop-buddy) recommends. With bonding required, the first GATT access, meaning the desktop's first access to the device's Bluetooth characteristics, triggers OS pairing. The device displays a 6-digit passkey, and the desktop prompts the user for it. From then on the link is AES-CCM-encrypted.

Her friend won't have to repeat this daily. Reconnects reuse the stored LTK, the long-term key kept from pairing, without prompting again. Helen's instructions can say: read the six digits off the gadget, enter them when the computer asks, and expect later reconnections to skip that step.